**Conditions for an in-place update of the self-hosted Agent Proxy**

An in-place update of Claude Code's self-hosted Agent Proxy keeps its account, key path, settings, and certificate authorities (CAs). It is allowed only when all three conditions hold. The unit is the proxy's systemd service file.

- Nothing but root and the proxy's account can change its program, settings, and request hooks.
- The account is non-root, serves the proxy alone, and has no `sudo` or root-granting group, including through the unit's `Group=` or `SupplementaryGroups=`.
- The unit and its drop-ins run nothing as root. Look for `PermissionsStartOnly` and an `Exec` prefix containing `+` or `!`.